**Pointing a VS Code plugin link at the right marketplace**

A plugin install link for Claude Code in VS Code identifies a marketplace by its source rather than by its name. A git SSH address like `git@github.com:owner/repo.git` qualifies, as does an `https://` URL or a GitHub repository written as `owner/repo`. Whichever form you use goes in the `marketplace` query parameter of the extension's `install-plugin` URL. In the pattern below, `my-plugin` and `owner/repo` are placeholders for your own values:

```text
vscode://anthropic.claude-code/install-plugin?plugin=my-plugin&marketplace=owner/repo
```